Notepad and manual pasting were how a developer at a driving school planned to create two YAML files on her Windows PC, to let Claude reach a private lesson-calendar server. PowerShell can write both.

The quickstart for MCP tunnels on Claude Platform (research preview, request access) uses here-strings, PowerShell's multi-line text blocks. The proxy config takes the double-quoted form, `@"..."@`, and refers to the tunnel domain variable set earlier:

```powershell
@"
listen_addr: ":8080"
tunnel_domain: $env:TUNNEL_DOMAIN
tls:
  cert_file: /data/tls.crt
  key_file: /data/tls.key
routes:
  echo: http://hello-mcp:9000
"@ | Set-Content -NoNewline -Encoding ascii -Path config/mcp-proxy.yaml
```

The compose file takes the single-quoted form. It opens with `@'` and closes like this:

```powershell
'@ | Set-Content -NoNewline -Encoding ascii -Path docker-compose.yaml
```

Both files go through `Set-Content` with the same two flags, `-NoNewline` and `-Encoding ascii`.